**Non-interactive sessions and workspace trust**

A non-interactive Claude Code session is an SDK session, a `-p` run, an `--init-only` run, or a session whose stdout is piped or redirected. In these sessions Claude Code does not show the workspace trust dialog, the prompt that gates settings-file hooks in interactive use. It treats the folder as trusted. As a result, hooks defined in a repository's settings files run even in a folder you never trusted.